**Toggling the changes pane mid-turn**

Opening or closing Claude Code's pane of uncommitted changes while Claude is still working takes effect immediately, provided the pane has already been opened docked once in that session; this holds until the session ends. Only the transcript line recording the toggle is held until the turn finishes. Outside the fullscreen layout, the whole command waits for the turn's end. A pane docked in a terminal shows the hint `/diff to close` in its header if there is space and the prompt holds the keyboard. The `/diff` command of the `diff` mod behaves this way.